**I'm new to this and got put in charge of setting up Claude Tag for our channels. Is it take-it-as-it-comes, or can I adapt it to how we work?**

You can adapt it. The person who sets Claude Tag up for a team's channels can customize Claude Tag for the workspace and can connect the team's tools to it.

Claude Academy's "Introduction to Claude Tag" course lists a resource on each of these topics as the next reading for someone in your role: one on customizing Claude Tag for the workspace and one on connecting your team's tools. It also suggests material for anyone using Claude Tag, including "Tasks to try with Claude Tag in your workspace", "Best practices for working with Claude Tag", and use cases organized by channel type.